# Design note: importing local sessions from the Claude Compliance API into a table

**Request.** The importer reads sessions from List local sessions, a Claude Compliance API endpoint. It issues a GET to `https://api.anthropic.com/v1/compliance/apps/sessions/local`, so there is no body to build, and the simplest form carries no query parameters either. Filters such as `created_at` and `updated_at` are optional additions.

**Identifier columns.** Each returned session carries four IDs in different shapes.

| Field | Shape | Column decision |
|---|---|---|
| `id` | starts with `clls_` | text, never parsed |
| `workspace_id` | starts with `wrkspc_`, such as `wrkspc_01SvYKoWVRVHoEbwESNvzYdR` | nullable text |
| `user.id` | starts with `user_`, such as `user_01GpKpLmNoPqRsTuVwXyZaBc` | required text |
| `organization_uuid` | plain UUID with no prefix | UUID |

A UUID column suits only the organization. The session `id` is opaque and its format may change without notice. `workspace_id` is null for sessions that are not attributed to a workspace.

**Product column.** `product_surface` records where the session ran; a Cowork session shows `"product_surface": "cowork"`. New values appear as coverage expands, and the field is null when the surface was not recorded, so the column is nullable free text and not a closed enumeration.

**Time columns.** Timestamps arrive as RFC 3339 strings in UTC, for example `"created_at": "2026-07-09T14:02:11Z"` and `"updated_at": "2026-07-09T15:47:33Z"`. `updated_at` is always at or after `created_at`. Neither is treated as fixed: `created_at` reflects the earliest retained inference call, so it moves when older calls pass the organization's retention boundary, and the listed `updated_at` can momentarily lag a session that is still active.